**Q: We deploy with Kustomize, and our Claude Enterprise MCP tunnel install isn't called `mcp-tunnel`. Do the connect token replacement commands even apply to us?**

A: They apply with two adjustments. Installs managed by `kubectl apply` (Kustomize included) or by Argo CD follow the Helm instructions wherever the tool has no instructions of its own. And since your install has a different name, put that name in place of `mcp-tunnel` in every step and every command.

The defaults are these, unless a step says otherwise: Helm commands use `values.yaml` and the name `mcp-tunnel`, and Docker Compose commands run in the install's deployment directory.